Retrieving a record from a life science data collection, or Core, is handled by one tool per Core: `get_amass_biomedcore_record`, `get_amass_trialcore_record`, `get_amass_drugcore_record`, `get_amass_regulatorycore_record`, `get_amass_genecore_record` and `get_amass_patentcore_record`. Alongside them sit `get_amass_regulatorycore_document_section` and `send_feedback`. Adding the six search tools, one per Core, brings the count to 14, the full tool set of the Amass Connector listed in the Claude marketplace.